A language-learning startup sizes its lesson prompts locally with `tiktoken` before sending them to Claude. The estimates keep coming in low. English grammar notes are off by a noticeable margin, and the Japanese and Turkish lessons are off by far more.

This pattern is expected. `tiktoken` is OpenAI's tokenizer, and it undercounts Claude tokens by about 15-20% on typical text. On code or non-English input the undercount is much larger. A single correction factor tuned on the English notes would therefore still miss on the foreign-language lessons.

The Claude API's `count_tokens` endpoint (`POST /v1/messages/count_tokens`) gives the accurate figure. In the Anthropic TypeScript SDK, the call is `await client.messages.countTokens({model, messages})`, and the number is in `.input_tokens`. The `model` passed should be the same ID that later generates the lessons, such as `claude-opus-5-6`.